**Q: Besides tool calls, what moments can I hook into with the Python Agent SDK? I'd love to run some code when a prompt comes in, and maybe track subagents too.**

Both are covered. Hooks are callbacks that the Python Agent SDK (`claude-agent-sdk`) calls at particular events, and its `HookEvent` type includes six lifecycle events alongside the tool and permission ones:

- `UserPromptSubmit` is called when a prompt is submitted.
- `Stop` is called when stopping execution.
- `SubagentStart` is called when a subagent starts.
- `SubagentStop` is called when a subagent stops.
- `PreCompact` is called before message compaction.
- `Notification` is called for notification events.

For your case, use `UserPromptSubmit` for incoming prompts, and pair `SubagentStart` with `SubagentStop` to follow subagents from start to end.